**Q: So say I'm chatting with Claude in my browser at work, and I ask it to do something with a bunch of files, and then I have to leave. With Unified Claude on our Team plan, could I check on it from my phone?**

Yes. Unified Claude, which merges chat and Claude Cowork into one conversation on Claude Team plans, handles this by moving the work to the cloud. When a task needs to run code or work with files, Claude keeps going in the same conversation in the cloud and returns the finished work there. Because of that, a task you start on the web can be picked up on mobile or on desktop.